On a platform that doesn't take the `fallbacks` field, retrying refused Claude requests on another model calls for client-side fallback in place of the server-side fallback beta. Where the field is supported, the request still needs an accepted `server-side-fallback` beta, and adding `server-side-fallback-2026-07-01` supplies it. Both problems surface as the same 400 `invalid_request_error`:

```text
fallbacks: Extra inputs are not permitted
```